Olga's budget planner for a community theater is set up to open beside the chat automatically. During a demo, the lookup behind it fails with an error and the planner stays in the conversation. A board member also asks whether it could take over the whole chat area on launch.

Both points depend on how Claude treats `preferredDisplayMode` set to `fullscreen` in `_meta.ui` of an MCP App's `ui://` resource. Claude tries once to move the view (one rendered instance of the app's UI) to the side panel. That attempt comes after the view has started and the tool call has returned without an error, and the failed call didn't meet that condition. Despite the value's name, the preference doesn't open the view full screen. The field is an extension outside the MCP Apps specification, and the side panel isn't available in every organization or conversation.